A team that manages Bundle attachments through the beta Claude Tag API (Claude Enterprise organizations only) may find Claude holding a Claude Tag Bundle's access in a channel that its code never touched. A person can cause this by setting a rule that applies one Bundle across many channels at once, known as a channel rule. Such rules fall outside Claude Tag read-only mode, so having the mode on doesn't block them.